Someone who wants to look up a purchase request, an approval, a vendor, a purchase order or an invoice without leaving Claude can do so when those records are kept in Zip. The Claude Marketplace carries a plugin for this, found at claude.com/marketplace/plugins/zip. In the words of its listing, the product behind it, Zip, is "the AI for Procurement platform."